**Knowing what state a Zoom meeting is in on Windows**

An app built on the Zoom Meeting SDK for Windows can tell where it stands relative to a meeting. With no meeting, the state is `MEETING_STATUS_IDLE`. While connecting it is `MEETING_STATUS_CONNECTING`, and while waiting for the host it is `MEETING_STATUS_WAITINGFORHOST`. Being in the meeting corresponds to `MEETING_STATUS_INMEETING`. The remaining states are `MEETING_STATUS_RECONNECTING`, `MEETING_STATUS_DISCONNECTING`, `MEETING_STATUS_ENDED` for a meeting that has ended, and `MEETING_STATUS_FAILED`. The Zoom plugin's Windows reference in Anthropic's knowledge-work-plugins repository lists these eight under the type `MeetingStatus`.